Kenji has a puzzle. Claude Code talks to Amazon Bedrock without trouble in his terminal, yet the Claude Code extension in his JetBrains IDE can't load credentials. He has been switching back to the terminal for every request.

The probable cause is that the IDE process never inherited his shell environment, so the provider variables his terminal has aren't visible to the extension. This can happen with the VS Code extension as well, and with Google Cloud's Agent Platform or Microsoft Foundry as the provider. There are two fixes. Kenji can define the provider environment variables in the IDE's own settings, or he can start the IDE from a terminal in which those variables are already exported.